**Generating and editing Form.io forms with Claude**

Creating or changing Form.io forms and resources means working with their form JSON schema, and calling the platform means knowing its API endpoints. One Claude marketplace entry addresses both needs: it supplies schema guidance for forms and resources, a skill library spanning all of the Form.io API's endpoints, and the Form.io MCP server, bundled together. That entry is the plugin named Form.io.